Admin access to a GitHub repository, plus a paid GitHub plan if that repository is private, is what it takes to make Claude's approval check mandatory. The check in question is named **Claude Approvals**, and it tells each pull request whose approval is outstanding. Admin access is listed separately from permission to merge into the default branch, which setting up Claude Approvals also requires.